A catering company's office manager has to hand the accountant an organized record of the freelancers paid over the year, and she wants to know what the finished document will contain. The tax-season-organizer skill in Anthropic's Small Business plugin calls it the 1099 prep package and gives it seven sections in order:

1. Header
2. Summary
3. 1099-NEC candidates table
4. Missing W-9 action list
5. Near-threshold table
6. Payment processor note
7. Next steps checklist

The 1099-NEC is the form the skill ties to contractors paid USD 600 or more for services, and the W-9 is a form contractors provide before filing. The header is an H2 (second-level heading) reading "1099 prep list" with the tax year. Its subline carries the prepared date, "For review by your accountant," and "Not tax advice."